Where does the credential for an MCP server go in Claude Managed Agents? It stays out of the agent definition, since `mcp_servers` entries hold the server's type, name and URL without authentication. Credentials for those URLs are kept in a vault, and the session is what brings the vault in. With the Ruby SDK, the link is made at session creation by listing the vault's ID in `vault_ids`.

```ruby
client.beta.sessions.create(
  agent: {type: "agent", id: agent.id, version: agent.version},
  environment_id: environment.id,
  async_tools: {type: "enabled"},
  vault_ids: [vault.id] # credentials for the agent's MCP server URLs
)
```